**Our dashboard tracks spend per request, and it dropped nicely after we tightened the output cap on our Claude coding agent. Did we win?**

Probably not, because spend per request is the wrong unit. Measure cost per solved task. In Anthropic's coding runs, a tight `max_tokens` cut off a large share of attempts, and few of those truncated attempts were solved. Capped runs did spend less per attempt, but they bought proportionally fewer solves, so cost per solved task didn't improve. Add a solve count to the dashboard and divide spend by it before declaring a saving. On the Claude API, `max_tokens` should be a backstop, not a tuning knob for cost.